When a project's designs live in Figma, a developer using Claude Code needs a way to put those designs in front of Claude. Claude Code handles external services through MCP servers, where MCP means Model Context Protocol. The server that makes Figma designs accessible to Claude goes by the name figma-context-mcp.